Every Friday afternoon, a sales analyst named Keiko would like her pipeline summary delivered in Zoom Team Chat by an automated sender instead of under her own name. She asks a developer colleague how such a timed delivery is put together.

The developer follows the bot approach described in the team-chat skill of the Zoom plugin, a partner-built Claude plugin in Anthropic's knowledge-work-plugins GitHub repository. The skill says that a scheduled alert sent as a bot uses the Zoom Chatbot API and runs in this order: a cron job, meaning a task started on a schedule, triggers; it requests a bot token; and it sends a message card.

This differs from the skill's other approach, the Team Chat API, where the job refreshes a user token and sends a message to a channel. For Keiko's summary, the Friday job requests the bot token and then sends the card.